If another organization has a plugin called `acme-weather` in the Claude plugin directory, then `Acme-Weather` and `acmeweather` are treated as identical to it, since capitalization and punctuation don't make a name different. A name that only resembles the existing one can be submitted but waits for an Anthropic reviewer, with the finding **Name may be confused with an existing listing**. An identical name can't be submitted at all, and the developer portal's validation report lists it as **Name is taken**.